During code review, Daniel flags every `println!()` in a colleague's Rust server that supplies tools to Claude. He remembers being told that printing to the console breaks this kind of server. His colleague points out that clients reach this one over HTTP.

The colleague is right, because the logging rule for Model Context Protocol (MCP) servers depends on how the server communicates. For an HTTP-based MCP server, logging to standard output (stdout) is fine, since it doesn't interfere with HTTP responses. Lines like this can stay:

```rust
println!("Processing request");
```

Daniel's rule belongs to STDIO-based MCP servers, which talk to their client over standard input and output. There, writing to stdout corrupts the JSON-RPC messages and breaks the server, so `println!()` and `print!()` are forbidden. If the project later moved to STDIO, those lines would have to become `eprintln!` calls, which write to stderr.